**Worked example: triggering background compaction in Python with Claude Opus 5.6**

A chat about a recipe app's data model runs on `claude-opus-5-6` through the Anthropic Python SDK. It uses background compaction, the Claude API beta in which a summary of the history is requested without stopping the conversation. The code below runs after each ordinary `response` has been appended to `history`; `pending` starts as `None`, and `turn` counts through the list `QUESTIONS` from 1.

```python
from concurrent.futures import ThreadPoolExecutor

import anthropic

client = anthropic.Anthropic()
executor = ThreadPoolExecutor(max_workers=1)
COMPACT_AT_TOKENS = 2000
SYSTEM = "You help design a recipe app's data model. Keep answers short."

# inside the loop, after each reply
conversation_tokens = response.usage.input_tokens + response.usage.output_tokens
if (
    conversation_tokens > COMPACT_AT_TOKENS
    and turn < len(QUESTIONS)
    and pending is None
):
    sent = len(history)
    pending = executor.submit(
        client.beta.messages.create,
        model="claude-opus-5-6",
        max_tokens=16000,
        system=SYSTEM,
        betas=["compact-2026-09-04"],
        messages=history.copy(),
        compaction={"type": "summarize"},
    )
```

Output tokens are added to input tokens because the reply becomes part of the next request. The threshold of 2000 is deliberately low so that a short chat compacts; a real application sets it near its actual input budget, leaving the context window enough room for turns that come in before the swap.

The `pending is None` condition enforces one compaction request at a time: a second must not start until the first is swapped in or has failed. `sent` captures the message count at the moment of sending, so the later swap can remove just those messages and preserve whatever was added afterward.

`executor.submit` hands the call, with a copy of the history, to Python's own thread pool, and the program proceeds to the next turn immediately. From then until the swap, it only appends to `history` and edits nothing already there.